A junior C++ developer on a sales demo app has been asked to make the Windows client react whenever someone begins or ends showing their screen. He doesn't know where that news reaches his code.

In the Zoom Video SDK for Windows, it arrives through `onUserShareStatusChanged`, which the app overrides in a class derived from `IZoomVideoSDKDelegate`. The callback receives a share helper, the user, and a share action, which represents one specific share stream. The example in the Windows guide of the Zoom plugin for Claude returns early if `pShareAction` is null, then reads the share's status and type:

```cpp
class MyDelegate : public IZoomVideoSDKDelegate {
public:
    void onUserShareStatusChanged(
        IZoomVideoSDKShareHelper* pShareHelper,
        IZoomVideoSDKUser* pUser,
        IZoomVideoSDKShareAction* pShareAction) override
    {
        if (!pShareAction) return;

        ZoomVideoSDKShareStatus status = pShareAction->getShareStatus();
        ZoomVideoSDKShareType type = pShareAction->getShareType();
    }
};
```

The example then switches on `status` to decide whether to subscribe or unsubscribe.